Text you select in some excluded or ignored files is withheld only by the Claude Code chat panel in VS Code, and the Claude Code CLI running in the integrated terminal does not do this. The CLI there does follow the two VS Code settings that stop automatic sending of editor context. For the open file's path, that setting is `claudeCode.attachOpenFile`, and for selected text it is `claudeCode.attachSelection`, which needs Claude Code v2.1.300 or later.